Sending an entire Skill folder to Claude Platform does not require zipping it or listing its files one at a time. Directory upload for custom Agent Skills (bundles made of `SKILL.md` and supporting files) is available in three tools. From the command line, the CLI offers `ant apply`. Rust SDK code uses `Upload::from_dir()`. Python SDK code calls `files_from_dir()`, for instance `files_from_dir("financial_skill")` after `from anthropic.lib import files_from_dir`.